Marcus works days as a paralegal and studies at night, so he has few hours to spare. His older cousin insists that he must master wills and divorce law, but Marcus has heard that his state changed its test.

The `bar-prep-questions` skill in the Law Student plugin of Anthropic's claude-for-legal repository describes NextGen jurisdictions, those adopting the NCBE's NextGen Bar Exam, as rolling out starting July 2026. According to the skill, they use an integrated foundational-concepts format that drops four standalone tested subjects: Trusts & Estates, Family Law, Conflict of Laws and Secured Transactions. Some underlying concepts may still appear inside integrated questions.

Other jurisdictions continue to give the traditional Uniform Bar Exam, so Marcus first has to confirm which format his state administers. The skill points students to the NCBE's site, where the NextGen subject outline is at https://www.ncbex.org/exams/nextgen.